**`messages.create` and its three parameters**

`messages.create` is the SDK function that a Claude API call goes through. A request specifies three things. `model` chooses which Claude model handles the request, `max_tokens` caps how long the response can be, and `messages` holds the list of messages. In the Anthropic TypeScript SDK, the three appear together like this:

```typescript
import Anthropic from "@anthropic-ai/sdk";

const client = new Anthropic();

const msg = await client.messages.create({
  model: "claude-sonnet-5",
  max_tokens: 2048,
  messages: [{ role: "user", content: "Hello, Claude" }],
});
```